**Q: Entra's provisioning screen wants a "Tenant URL" and a "Secret Token" for Claude for Government. Where do those come from?**

Both come from the SCIM settings on your tenant's Identity and access page. For the *Tenant URL*, copy the **SCIM base URL**, the address your identity provider pushes user and group updates to. Okta labels the same field *SCIM connector base URL*.

For the *Secret Token* (or your provider's equivalent field), click **Generate token**. That creates the bearer token the provider uses to authenticate to the SCIM address, and you paste its value into that field. Token generation requires at least one verified domain on the tenant. The full value appears only once, so copy it over before clicking Done.